**Q: Tight budget here. Repeating my full eval for a Claude API latency test costs more than I can spend. Options?**

Use a slice of the eval. The usual way to see measurement noise is to run the current setup twice on the eval and treat the gap between those two runs as the noise level. When your budget can't hold those repeats across every task, do them on a subset of the tasks instead. The trade-off is in what you may claim afterwards: a slice gives you a direction, not a number. You can report that the change appears to shorten the wait or to lengthen it, but you shouldn't quote a figure as the size of the improvement.